A developer at a language-tutoring startup opens the Claude Console every Monday, copies numbers from the Usage and Cost pages into a spreadsheet, and emails it to the founders. She wants a script to do that job.

The Usage and Cost Analytics API on Claude Platform, currently in beta, fits. It reports an organization's historical token usage and cost, and for a Claude Console organization the data is similar to what those two Console pages show. The caller chooses the dimensions, meaning the attributes by which totals are split. Examples include model, workspace, API key, and the user or service account behind each request.

Her script can call `GET /v1/organizations/analytics/usage` for token counts and `GET /v1/organizations/analytics/cost` for USD, passing the dimensions she wants in `group_by[]`. Each request carries the `anthropic-beta: analytics-usage-cost-2026-08-24` header and an `anthropic-version` header.